Blocks deals, Slows deals, Confuses customers and Invisible are the four levels of business friction, from most to least severe. Critical, High, Medium and Low are the four levels of legal risk. Each SaaS-specific finding in a subscription agreement review carries one rating from each scale. The arrangement is called dual severity, and it is required by saas-msa-review, a skill in the commercial-legal (Commercial Counsel) plugin of Anthropic's claude-for-legal GitHub repository.